Setting a numeric target for thinking tokens is possible on models with legacy manual extended thinking, for example Claude Opus 4.6; Claude 4.7 and later models reject it. The number is something the model aims for and not a hard limit, and it is measured against the complete thinking instead of the summary sent back. So that the response has space, it has to stay below `max_tokens`, with interleaved thinking as the exception. The Messages API field is `budget_tokens`, shown as `N` in `thinking: {"type": "enabled", "budget_tokens": N}`.